The compliance activity feed records every change that an admin makes through the connector endpoints of the Claude Admin API. Those changes include approving or denying a connector request and setting or removing a block on a connector. Anthropic announced this on December 9, 2026, with the connector endpoints in beta on Enterprise plans and HIPAA organizations not included.